**Q: I set `store.allow_unencrypted_credentials` to `true` on my self-hosted Claude Managed Agents server. That means I can drop the encryption key entirely, right?**

Only in some deployments. That setting lets a server with the `postgres` backend start without `store.credentials_encryption_key` and store credentials in plain text, but four cases still require a key:

- The database has had a key at any point.
- The deployment runs on Docker Compose.
- `git.allowed_hostnames` is set.
- OAuth credentials are stored without a secret manager.

If any one of these describes your setup, supply the key through `CMA_STORE__CREDENTIALS_ENCRYPTION_KEY` regardless of the flag. The first case is worth checking before you remove anything: a database that once had a key keeps needing one.